**Why would a church need something like Pulpit AI? Don't most churches have staff to share sermons?**

Michael Whittle, Founder and CEO of Pulpit AI, says the typical staff is very small. In Anthropic's case study on the company he put it this way: "The average church has about 100 people, with just one pastor and an admin on staff. Pastors spend 30 hours a week preaching to 100 people, but lack the means to extend that message's reach." The case study adds that pastors put hours into weekly sermons but have limited resources to amplify them. Pulpit AI, which uses Claude to turn a sermon into 20+ pieces of content, is meant to address that gap.